Halfway through an afternoon of job hunting, a recent graduate on a free Claude account hits his usage limit sooner than he expected. He had been asking Claude to look up company news and to read postings from links he pasted. Both activities count. Free Claude users have usage limits that reset every five hours, and two features contribute to them: web search, where Claude searches the internet for current information, and web fetch, where Claude retrieves content from a specific URL.

His capacity returns at the five-hour reset. For tasks that need nothing current, such as rewording a cover letter, he can click the "+" button in the lower left corner of the chat window and click "Web search" so that its checkmark disappears. The new Claude experience has no such toggle.